**Tools in the Triple Whale plugin**

The Triple Whale plugin, which connects Claude to a user's Triple Whale data, lists ten tools on its Claude marketplace page:

- `explain-metric-change`
- `find-sql-examples`
- `get-available-tables`
- `get-date-range`
- `get-shop-info`
- `get-summary-kpis`
- `get-table-schemas`
- `pixel-attribution`
- `run-sql`
- `search-knowledge-base`

The listing presents these names in alphabetical order, and five of them begin with `get-`.